A customer's answer pasted into a fresh chat, with no attachments, is enough for Claude to continue a quote inquiry already under way. Before creating any form, Claude checks the Open work page under `## Open inquiries` for the reference of the request for quotation, or for the customer and part. A match means picking up the existing form at its `paused_at_step` and announcing this in the opening line of the reply. The customer-inquiry-intake skill in the Claude for Manufacturing plugin sets this check at ingest.